**A 400 error that no prompt change fixes**

Every call from a museum gift shop's product-tagging script started failing on the day the developer switched it to `claude-opus-5-6` on the Claude API. She shortened the prompt and removed the images, and the 400 error stayed.

One cause to rule out is data retention. Claude Opus 5.6 requires 30-day data retention unless the organization is eligible to use it with zero data retention. When a Claude API request does not meet that requirement, the response is a 400 error, and rewording the prompt does not address it.

Her next step is to find out which retention arrangement her organization has. If it uses zero data retention, she needs to know whether it is eligible to use Claude Opus 5.6 that way. Organizations on zero data retention, and anyone calling the model through a cloud platform, should check the model-specific data retention requirements before they start.